A museum audio-guide chatbot notices when a gallery is about to close and wants Claude to mention it in the next reply only. The developer's workaround inserts a note and strips it out afterward, which on models with preserved thinking makes the thinking after it invalid.

The Claude API has a turn-scoped system message for this: a reminder that the API itself clears. The app sends the beta header `mid-conversation-system-clear-at-2026-08-21` and appends this after the newest user message:

```json
{
  "role": "system",
  "clear_at": "next_user_message",
  "content": "Mention that the east gallery closes soon."
}
```

When the next user message arrives, the API clears the reminder and Claude stops reading it. A user message made only of `tool_result` blocks counts as that next message, so a tool call ends the reminder too. The app keeps the cleared message in `messages`. The model must be one that accepts mid-conversation system messages.